`output_tokens_details`, part of the `usage` object in a Claude Messages API response, has held a `thinking_tokens` count since May 27, 2026. The full path is `usage.output_tokens_details.thinking_tokens`, and the number states how many of the billed output tokens were extended thinking. No beta header was required to receive it. For streamed responses there was one restriction: the breakdown appeared on the final `message_delta` event and on no other event.